Priya runs developer tooling for a mid-sized logistics company. Her engineers say that Claude Code sometimes feels slow, and she wants to know which tools take longest and which return huge outputs, without asking anyone to time things by hand.

Claude Code's OpenTelemetry export covers this. With `CLAUDE_CODE_ENABLE_TELEMETRY=1` and a logs exporter such as `OTEL_LOGS_EXPORTER=otlp`, Claude Code logs a `claude_code.tool_result` event (`event.name` is `"tool_result"`) each time a tool finishes executing. Priya can group these events by `tool_name`, chart `duration_ms` (execution time in milliseconds), and compare `tool_input_size_bytes`, the byte size of the JSON-serialized input, with `tool_result_size_bytes`. For MCP tools, `mcp_server_scope` identifies the server's scope.

Her failure-rate query has to match `success` as a string, because its value is `"true"` or `"false"`. Rejected tool calls produce no such event.